**Q: I changed the effort in Claude Code's `/model` picker while Claude was busy, and it seemed to carry on as before. I assumed the change was instant. Bug?**

Probably not. In the `/model` picker, the left and right arrow keys adjust the effort slider as you select a model, and the new level starts with your next message at the latest. Until then, Claude can keep working at the old level, even if you switched to a new model.

If the level still hasn't changed after your next message, something may outrank your pick. The `CLAUDE_CODE_EFFORT_LEVEL` environment variable is one example, since it comes first in the order Claude Code uses to resolve effort. While such an override applies, Claude works at its level instead of yours.